**`bypassPermissions` is not restored on a terminal resume**

`bypassPermissions` is the Claude Code permission mode for bypassing permissions. A session that ended in it doesn't return to it when you resume from the terminal with `claude --continue`, `claude --resume <session-id>`, or `claude --resume <name>` matching one session. Claude Code instead uses the permission mode that a new session would start in.

To bypass permissions again, enable the mode at launch. Use one of its launch flags, or set this in user settings, `--settings`, or managed settings:

```
permissions.defaultMode: "bypassPermissions"
```